Four weeks into a Claude Enterprise rollout at a utility company, most departments are climbing while the field technicians' line on the dashboard sits flat. The admin is about to start changing settings. Active members by group is a breadth signal, a measure of how many members use Claude, so she should first check access and awareness by asking the group's lead. If the technicians don't know Claude exists or haven't been trained to use it, the fix is usually enablement rather than a settings change: a replay of the company workshop or a targeted session. The count alone can't settle this. The same low number would call for the opposite interpretation in a team that had access and stopped coming back, where onboarding and expectations are the place to look.